Yusuf, an integration consultant, is estimating how long it will take to wrap each part of Zoom Phone's texting features in a client library. One group in his checklist looks suspiciously small, and he asks whether he has missed some calls.

He has not. The SMS Consent tag of the Zoom Phone API contains a single operation, and the tag index in the Phone reference of the Zoom plugin for Claude gives its count as 1:

```
GET /phone/sms_consent/{consentId}/phone_numbers/opt_status
```

Its operation ID is `getNumberConsentOptStatus`, and it lists the opt statuses of phone numbers assigned to an SMS consent, identified by `{consentId}`. Because the only method under this tag is `GET`, Yusuf's wrapper needs one read function. The SMS and SMS Campaign tags are larger, with seven operations each.